**Encrypted advice: is the executor locked out too?**

*My `advisor_tool_result` block from `claude-opus-5-6` is unreadable. I'm worried that the consultation was wasted.*

It wasn't wasted. When `claude-opus-5-6` serves as the advisor in Claude's advisor tool (beta), it returns encrypted advice. The executor, which is the model carrying out the task, can read that advice. Your application can't.

Readability depends on which advisor model you choose. To inspect the advice yourself, name `claude-opus-4-8` as the advisor in the tool entry:

```python
tools=[
    {
        "type": "advisor_20260301",
        "name": "advisor",
        "model": "claude-opus-4-8",
    }
]
```

The executor and advisor still have to form a valid pair, and the request still needs the beta header `advisor-tool-2026-03-01`.